**Q: I assumed the ticket-triage skill in Anthropic's customer-support plugin just reads a ticket, labels it and stops. Is there more to it?**

Labeling is only the second of six steps. The ticket-triage skill, part of the customer-support plugin in the anthropics/knowledge-work-plugins repository, lays out this workflow for Claude:

1. Parse the issue.
2. Categorize and prioritize.
3. Check for duplicates and known issues.
4. Determine routing.
5. Generate the triage output.
6. Offer next steps.

The order puts the duplicate and known-issue check ahead of the routing decision, which is the recommendation of a team or queue. The workflow also continues past the written assessment, since its last step has Claude offer further help, such as drafting a full response to the customer.